**`type`, `source` and `title` on a search result citation**

`type`, `source` and `title` identify what a citation refers to in the Claude Messages API. For a citation of a `search_result` block (your own retrieved content), `type` is fixed at `"search_result_location"`. The other two echo the values you set on the original block. `source` is a string in every case, whereas `title` is either a string or null.

```json
{
  "type": "search_result_location",
  "source": "https://docs.company.com/quickstart",
  "title": "Getting Started Guide"
}
```